`messages.1.content.0` is an example of the position that opens a Claude API error message about modified thinking blocks. It points to the offending block in the request. The error is a 400 `invalid_request_error`, which a request can get when its thinking blocks don't match what the API returned. The message contains this text:

```text
`thinking` or `redacted_thinking` blocks in the latest assistant message cannot be modified. These blocks must remain as they were in the original response.
```